**In my experience the budget tier always means smaller limits. What do I give up in window size going from Claude Opus 4.7 to the cheapest current Claude models?**

Nothing in window size. The two lowest-priced models in the current lineup, Claude Haiku 5.5 and Claude Sonnet 5.6, each match Claude Opus 4.7's 1M-token context window and its 128K max output on the synchronous Messages API.

| Model | Price per million tokens (input / output) | Thinking | Knowledge cutoff |
| :-- | :-- | :-- | :-- |
| Claude Haiku 5.5 | From $0.10 / $0.50 | Adaptive | June 2026 |
| Claude Sonnet 5.6 | $2 / $10 | Adaptive (always on) | October 2026 |

The Haiku figure is a starting price. One setting does change: both models default to `medium` effort on the Claude API, whereas Claude Opus 4.7 defaults to `high`.